A Mac can run a brokered Microsoft Entra ID sign-in for Claude Desktop on 3P only when its broker components are in place. Brokered means that the operating system handles the sign-in, with no web browser involved. An administrator verifying such a Mac looks for an installed copy of the Intune Company Portal app and for a deployed Microsoft Enterprise SSO configuration profile. Those are the two macOS items to confirm when a user's sign-in in Claude Desktop on 3P reports "The OS identity broker is unavailable".